Three test names make up the list of checks that currently guard hand-written lists in the Anthropic SDK for Python against drifting from their generated types. The repository's `CLAUDE.md` guide calls these checks tripwire tests. Two of them exist in both a stable and a beta version: `test_message_delta_fields_are_all_accumulated` and `test_tracks_tool_input_type_alias_is_up_to_date`. The third on the list is `test_binary_media_types_track_generated_api_types`.